**I assume I need the Claude Security plugin installed on my laptop before joining Claude for Security Leaders, Level 2. Correct?**

No, there is nothing to install. Anthropic's "Claude for Security Leaders, Level 2" workshop runs entirely as a guided browser simulation of the Claude Security plugin, which is in beta. The exercises are carried out on a practice app inside that simulation, so the threat model, backlog, fix and variant-hunting work all happen in the browser on the practice app. You join the virtual session and follow the guided simulation without setting up the plugin yourself.